A warehouse analyst's inventory dashboard packs dozens of tiny icons into each row. He wishes his agent could take a closer look at one part of the screen before pressing anything.

Claude 4.6 and 4.7 models can do this through the zoom capability in computer use, which lets the model inspect specific screen regions at higher resolution before clicking. Anthropic's May 13, 2026 guide "Best practices for computer and browser use with Claude" recommends it for dense UIs, since click accuracy degrades as targets get smaller. He enables it in the tool configuration by setting `enable_zoom` to `True`:

```python
{
    "type": "computer_20251124",
    "name": "computer",
    "display_width_px": 1280,
    "display_height_px": 720,
    "enable_zoom": True
}
```

The `display_width_px` and `display_height_px` values in that configuration should match the actual dimensions of the screenshots he sends.